# FAQ: getting work into and out of a Claude Desktop Code session

**How do I see a session's folder in my own editor?**
Find the **⋯** menu on the session's row in the sidebar, or after its title, in the Code tab of Claude Desktop. Select **Open in**, then an installed editor or your file manager, and the folder opens in that app.

**Can a session I've already started be handed to the cloud?**
Yes, through **Continue in cloud** in that same menu, unless the session runs over SSH or in WSL. The new cloud session receives your conversation as a summary. A dialog tells you two things ahead of confirmation: whether your files come along, and whether this session is archived when the cloud session is ready.

**Can I bring in a claude.ai chat without moving it?**
In a local session, type `@` in the prompt box and pick the chat. The original stays where it is. The option is rolling out gradually.

**What does Claude Code store when I do that?**
Adding or moving a chat leaves a copy on your computer that later sessions can read, possibly with the chat's files and tool results.

**Does deleting the chat erase that copy?**
No. An organization's custom data retention period for chats doesn't cover it either. Delete the session to remove the copy, including on claude.ai/code if it shows up there. Other copies may remain, and Anthropic keeps a copy of the session as well.